Home renovators keep a single chat open with a project assistant from demolition through final paint. The developer's fix for the growing history is a function that deletes the oldest turns, and users complain that early decisions vanish.

Claude Models on Google Cloud (Anthropic managed) has features for long conversations to evaluate in place of that function. Two kinds of compaction are offered, threshold compaction and on-demand compaction, both in beta. Context editing, message threads and Resumable Messages are in beta as well.

When the project moves from plumbing to tiling and the instructions need to change, mid-conversation system messages are available and are not marked beta. Two features listed under them are beta: mid-conversation tool changes and turn-scoped system messages.

The **Availability** section of each feature's page names the supporting models.